`Transcript writes are failing` is a Claude Code warning that its writes to the session's transcript file are not succeeding. It names the cause along with the underlying error code:

```text
Transcript writes are failing (disk full — ENOSPC) · recent messages may not be saved for resume
```

Fix whatever the code points to:

* `ENOSPC`: free disk space
* `EDQUOT`: raise or clear the quota
* `EACCES`, `EPERM`, or `EROFS`: restore write access to the transcript location